A tutorial may tell you to run `/plugin marketplace add anthropics/claude-code` in Claude Code before installing a plugin. Leave that step out and add the plugin from Anthropic's official marketplace with this shell command:

```bash
claude plugin install <plugin>@claude-plugins-official
```

The reason is that the plugin catalog in the `anthropics/claude-code` repository is deprecated. The deprecated marketplace goes by the name `claude-code-plugins`.